**Flag precedence over a stdin body in `ant`**

Flag precedence is the rule that Anthropic's `ant` CLI follows when a stdin body and a flag set the same top-level scalar or array field: the two inputs are merged and the flag wins. For an array, winning means full replacement, with nothing appended to the stdin elements. In this beta agent command, `--name` overrides a `name` in the file, and a `--tool` flag, if added, would replace the file's whole `tools` array.

```sh
ant beta:agents create --name "Staging Agent" < agent.yaml
```